Priya builds an internal gateway on the Model Context Protocol (MCP). One protocol feature it relies on has been marked as on its way out. Her plan is to watch the proposal queue and start migrating when someone files a formal request to delete the feature.

That request will never appear. Under SEP-2596, the Specification Feature Lifecycle and Deprecation Policy (a Final Process SEP created 2026-04-17), removing a Deprecated feature needs no SEP of its own. A SEP is the proposal that MCP specification changes go through. Once the minimum deprecation window has elapsed, the Core Maintainers carry out the removal at their discretion during release preparation, under the governance decision process.

Priya should plan against the feature's earliest removal, listed in MCP's deprecated registry. SEP-2596 is a historical record, so the current specification and its changelog hold the authoritative requirements.